Work on a dataset does not have to restart in every new chat if earlier results are kept somewhere Claude can reach again. Storing results as tables that last from one session to the next makes this possible: Claude goes back to the saved tables later, and the analysis accumulates. This persistence is a feature of Rippit, a plugin listed on the Claude marketplace.